**`~/.claude.json` in Claude Code**

`~/.claude.json` holds your account details, per-project trust decisions, personal Model Context Protocol (MCP) servers and UI toggles for Claude Code. It is read at session start for your preferences and MCP servers. Claude Code also writes back to the file, which happens when you change a global config option in `/config` or trust a project folder.